TRANSCRIPT and VTT are separate file types among Zoom cloud recording files, as listed in the File Types Reference of the partner-built Zoom plugin for Claude. According to that table in the plugin's Recording & Transcription guide, TRANSCRIPT is a JSON transcript with timestamps and carries the .json extension, while VTT is a WebVTT captions file with the .vtt extension.